**I'm seeing `<thinking>` tags in Claude Opus 5 replies. I already told it "do not think" and banned those tags by name. What else can I do?**

Both of those rules are worth changing. When thinking is disabled, Claude Opus 5 can emit `<thinking>` tags or other internal XML tags into the visible response. A system prompt rule telling it not to think or not to reason makes the leakage worse, so remove it. Calling out thinking tags by name is also less effective than a general rule, so use broad wording:

```text
Do not include internal or system XML tags in your response.
```

If your integration allows it, the primary mitigation is to re-enable thinking and control token cost with a lower effort level.